# Reference: memory in Claude Desktop on 3P, by version

In Claude Desktop on third-party (3P), Claude records what it learns about a user during tasks (working preferences, project context, and corrections) in short Markdown files and reads them at the start of subsequent sessions. A scheduled task in the Claude tab outside a project has read access but saves nothing.

| Version | Behavior |
|---|---|
| 20.3155.0 or later | Chat conversations outside a project also read and write the files, except in Claude for Government. |
| 20.10192.0 or later | Claude is instructed to save what the user said and not its own conclusions. Private details, such as health conditions, pay, or ID numbers, are to be saved only when the user asks Claude to remember them. |
| 20.12914.0 or later | Claude is instructed to update a private detail that a file already holds when the user reports that it changed. Notes that Claude is about to save in the Claude tab are checked for planted instructions. |

Two limits apply. The rules about content are instructions given to Claude, and the app doesn't compare the files with them. The planted-instruction check leaves three things uncovered: notes typed by users, imported notes, and the memory of Code sessions.

The files are under `local-agent-mode-sessions/.../memory/memory/`. The app syncs none of them to a server, and they leave the device if the user exports them or an administrator copies them. Whatever Claude reads from them joins the session and travels to the configured inference provider with the rest of the conversation.